**Deciding What Kind of Ticket It Is**

Anthropic's knowledge-work-plugins repository on GitHub contains a customer-support plugin, and one of its skills, ticket-triage, instructs Claude on how to categorize, prioritize and route an incoming support ticket. Categorizing means assigning a primary label such as Bug, How-to, Feature request or Account, with an optional secondary label.

The governing principle is that root cause drives the category. A customer who cannot log in appears to have an Account problem, but if a bug is what prevents the login, the skill calls for the Bug category. A related rule settles mixed tickets: when one customer reports a bug and a feature request together, the bug is primary.

Three typical sentences separate the categories that are easiest to confuse. "It used to work and now it doesn't" indicates a Bug. "I want it to work differently" indicates a Feature request. "How do I make it work?" indicates a How-to. For uncertain cases the skill tells Claude to lean toward Bug, on the reasoning that it is better to investigate than to dismiss.

The line between a bug and a feature request matters later, because the skill routes tickets by category and complexity. Engineering receives confirmed bugs that need code fixes, along with infrastructure issues and performance degradation. Product receives feature requests that have significant demand, along with design decisions and workflow gaps. Both rules carry a condition: the bug must be confirmed and need a code fix, and the feature request must show significant demand.